"Summary indexed documents" names an advanced approach to retrieval-augmented generation (RAG), the method commonly used when an LLM searches a set of documents. It is meant for exploring a large collection, for example a corpus of legal documents handled with Claude. Compared with traditional RAG methods, it has two advantages: it ranks documents for retrieval more efficiently, and it consumes less context while doing so.